In place, absent with the risk accepted, or simply absent: those are the only three positions that a person can record when attesting to a control (a recommended setting or practice) on the claude.ai Security posture page. A control that is in place is recorded as `completed`. One that is missing while the organization accepts the risk is recorded as `accepted_risk`. One that is missing with no such acceptance stated is recorded as `control_failed`.